# Design note: planning for the end of the built-in safety check

Claude Desktop on third-party (3P) has a built-in safety check for Auto mode that comes to an end, alongside the provider's Auto mode review that sessions request through the LLM gateway. Several behaviors change at that point, so a deployment plan should cover them.

**Client version.** An older Claude Desktop still tries to use the built-in check after it has ended, and users see `Auto mode needs a newer version of Claude Code`. Although the message names Claude Code, the product to update is Claude Desktop, to 19.9903.1 or later. In the meantime, users should stay in **Manual** mode and not ask Claude to use a browser or the preview pane.

**Gateways that reject review requests.** If the gateway doesn't yet meet the review's requirements, two workarounds weaken:

* Setting `inferenceGatewayAutoModeServerChecks` to `false` by itself is effective only up to the end of the built-in check.
* New **Manual** sessions can avoid the failures, but after the check ends they ask for the review too when a browser or the preview pane is open to Claude's actions. Separately, from Claude Desktop 19.28495.1 on, **Manual** mode in the Claude tab asks for the review, so it may give no relief there.

**The fallback that survives.** To halt the failures on either side of that change:

1. Turn off **Allow Auto mode** (`autoModeEnabled`). Both tabs lose Auto mode.
2. Turn off **Server-side Auto mode checks** as well.
3. Have every user quit and reopen Claude Desktop.